The "Confirm it's you" screen appears when signing in to a Claude account that has two-step verification by text message turned on. After signing in with email, Google, or Apple as usual, the user enters the six-digit code texted to their phone and clicks "Continue." A code is needed each time they sign in this way, including in Claude Desktop, Claude Mobile, and the Claude Console. Signing in through an organization's single sign-on (SSO) is the exception and asks for no texted code.